**A `null` value in `role_ids` (`anthropic_rbac_group`)**

`role_ids`, the list of RBAC (role-based access control) Role IDs in the `anthropic_rbac_group` data source of the Anthropic Terraform provider, can come back as `null`. That value means role data was temporarily unavailable, which is a different result from an empty list. The documented response is to retry the read, since a retry tells the two cases apart. The provider is in public beta.